**Q: Claude answers CRM questions well in our sales channel, but when I ask similar things in my Claude Tag DM the answers are much thinner. Is something broken?**

Nothing is broken. In Claude Tag, a channel's connections stay with that channel, so systems connected to a team channel, like the CRM or the tracker, aren't available in a direct message (DM). In the DM, Claude works from your own connectors and what you paste, so questions about those team systems get thinner answers. Ask them in the channel that has the connection. The separation runs the other way too: your DM is not visible to any channel, and nothing you do there reaches the team's channels.